Five models left readable thinking out of their Claude API responses by default as of June 9, 2026: the newly launched Claude Fable 5 and Claude Mythos 5, along with Claude Opus 4.8, Claude Opus 4.7, and Claude Mythos Preview. An interface meant to show users a summary of the reasoning therefore needed an explicit setting. The field responsible was `thinking.display`, whose default on these models was `"omitted"`, and the value that returned readable thinking summaries was `display: "summarized"`.